Riders of a bike-share service report broken docks, and an agent files those reports through a protected MCP server. The developer already has a vault and wants the raw HTTP call that lets the agent get its own token.

Self-hosted Claude Managed Agents does this with a `wag` credential, the vault entry for workload authorization grants (beta):

```bash
curl -sS --fail-with-body "$ANTHROPIC_BASE_URL/v1/vaults/vlt_011CZkZDLs7fYzm3hXhGLUvx/credentials" \
  -H "x-api-key: $ANTHROPIC_API_KEY" \
  -H "anthropic-version: 2026-10-21" \
  -H "anthropic-beta: managed-agents-2026-04-01,self-hosted-2026-12-01" \
  -H "content-type: application/json" \
  -d '{
    "display_name": "Tickets",
    "auth": {
      "type": "wag",
      "mcp_server_url": "https://mcp.example.com/tickets",
      "scope": "tickets:read"
    }
  }'
```

`ANTHROPIC_BASE_URL` points at the self-hosted server. A team that uses single sign-on swaps the `x-api-key` header for `Authorization: Bearer <token>`. Of all the steps that give an agent access, this POST is the only request that needs the `self-hosted-2026-12-01` beta, which is sent next to `managed-agents-2026-04-01`.